A translation agency's pipeline runs different Claude models for different clients: one for marketing copy, another for technical manuals, a third for short labels. The developer wrote one routine that collects declined requests after a bulk run and resends them to another model, and wants to know which models it applies to.

On Claude Platform, this pattern is retrying refused batch requests. It is needed because Message Batches have no server-side fallback and a declined request returns as `succeeded` with the stop reason `refusal`. Its supported models are:

- Fable: `claude-fable-5-2`, `claude-fable-5-1`, `claude-fable-5`
- Mythos: `claude-mythos-5-2`, `claude-mythos-5-1`, `claude-mythos-5`
- Opus: `claude-opus-5-6`, `claude-opus-5-5`, `claude-opus-5`
- Sonnet: `claude-sonnet-5-6`, `claude-sonnet-5-5`
- Haiku: `claude-haiku-5-5`

The developer can compare each client's model ID with these twelve. A client on `claude-sonnet-5-5` or `claude-haiku-5-5` is covered, as is one on `claude-opus-5-6`.